The on-call engineer for a Ruby-based appointment booking bot for salons wants alerts only when client onboarding is actually stuck, not every time a check runs.

When a platform checks a user profile for Enterprise Frontier Safeguards (EFS) approval on Claude Platform, three results call for troubleshooting, each with its own fix:

- `programs.efs.status` stays `pending`. Anthropic usually decides within seconds, and the fix for a lingering `pending` concerns a mark made under the zero data retention (ZDR) terms.
- `programs.efs` itself is empty, which is the case of a customer with no status. It is `null` in the API response, `nil` in Ruby, `None` in Python and Rust, and `Optional.empty()` in Java.
- A feature, such as `storage` or `human_review_exemption`, stays `inactive`.

A `rejected` status is a decision rather than a fault, and the salon chain is then treated as a customer without EFS.